`ANTHROPIC_AWS_BASE_URL` overrides the base URL that Claude Code uses for Claude Platform on AWS, the Anthropic-operated Claude API with AWS authentication and billing. Without the override, Claude Code computes the URL from the AWS region using this pattern:

```
https://aws-external-anthropic.{region}.api.aws
```

Claude Code resolves the region with the same precedence that it applies for Amazon Bedrock.